**Activate External Storage (Claude API, beta)**

Activate External Storage verifies pending External Storage and makes it available. External Storage is a bucket in the organization's own cloud account that has been registered through the Claude API. The endpoint is:

```
POST /v1/organizations/external_storage/{external_storage_id}/activate
```

Storage that is already available, active or draining comes back unchanged, without any check.